An inventory of existing pieces opens the input-gathering step of `/claude-api build-eval`, the workflow for building an eval (input examples, a runner and a grading method) for a Claude-powered application. The inventory looks for three things: test cases, where even an informal spreadsheet counts; a grader or scoring function; and a harness or script that runs the app over inputs. Anything found gets used, and only the missing parts get built. The workflow states which pieces it will reuse and which it will add before writing anything.